Two teams at a retailer reach Claude through different clouds. Aisha, the architect responsible for both, wants their agents to keep working while slow tools run, and she needs to know what each team's platform supports.

Anthropic's async tools, launched December 9, 2026, let an application tell Claude that a tool result is coming later. Support depends on the platform. They work in both the Messages API and Claude Managed Agents on the Claude Platform, Claude Platform on AWS, and Claude Models on Google Cloud (Anthropic managed). On Amazon Bedrock, Claude Models on Google Cloud (Google managed), and Microsoft Foundry, they are available only in the Messages API. Aisha should note the exact offering each team uses, because the two Google Cloud options differ, as do Claude Platform on AWS and Amazon Bedrock.